**Scope of srt's Windows profile read grant**

The Windows profile read grant of the Anthropic Sandbox Runtime (srt), an alpha feature that gives the sandbox group read and execute access to listed directories of a user's profile, is neither per session nor per user. After it has been granted, any sandboxed session on the machine can read those directories. The session's own configuration does not change this, and the access lasts until the grant is removed.